**Message threads in Resumable Messages without a token**

A message thread has its own recovery rule in Resumable Messages, a Claude Platform beta. When a turn on the thread is unfinished and has no usable resumption token, send the full conversation in a new create request, unless all you do is add a `user` message. If the request that adds the `user` message returns `thread_not_found`, send the full conversation in a new create request after all.